**Q: That renewal went well, and I have more in the portfolio. Must I walk Claude through the process again each time?**

Ask Claude to save the workflow as a skill. Renewal underwriting repeats the same loop every cycle. Claude pulls financials through the S&P Global connector and checks ratios against policy, you update the spread in Claude for Excel, and the memo gets drafted in Claude for Word. A saved skill captures those steps so that the next renewal in your portfolio follows them.

Do this once the workflow has worked for one deal. The credit decision on each renewal remains yours.